An email-drafting SaaS keeps two Anthropic organizations. One serves subscribers, who get Anthropic's safeguards through the product, and the other hosts tools for staff. A new platform engineer wonders whether both follow the same rules for recording Anthropic staff access, and she can't tell where that recording is active.

The feature is Access Transparency, which records Anthropic personnel access to the data it covers and can't be turned off once on. A company that offers Enterprise Frontier Safeguards (EFS, in beta) to its customers, which needs Anthropic's approval, follows different Access Transparency rules. Those rules apply only in the organization that carries the customers' traffic. This holds on Claude Platform, Claude Models on Google Cloud (Anthropic managed) and Claude Platform on AWS. The staff organization keeps its platform's usual per-workspace rules.

To learn which organizations and workspaces have Access Transparency, she asks the Anthropic account team.